**Q: Is any Claude integration built specifically for advisers and broker-dealers?**

Hadrius is. It is agentic compliance infrastructure for SEC- and FINRA-regulated firms, and its Claude Compliance API integration captures conversations and activity into a compliant books-and-records archive with automated surveillance. That lets advisers and broker-dealers adopt Claude while meeting their recordkeeping and supervision obligations.

The Compliance API gives security and compliance platforms access to Claude data, and it is available to Claude Enterprise plans and Claude Platform customers. Keep the product difference in mind: conversation content such as chats, uploaded files, and projects is available for Claude Enterprise, but prompts and model responses aren't available through the API for Claude Platform. Hadrius provides a setup guide for the integration.